# Worked example: choosing a GitHub method for Auto-fix and a project

A team keeps its code in three private GitHub repositories: `web`, `api`, and `billing`. It wants two things from Claude Code cloud sessions, which are Claude Code sessions running on cloud infrastructure. It wants Auto-fix on its pull requests, and it wants a project, the feature in which Claude starts and tracks many cloud sessions for one body of work.

**Step 1: List the connection methods.** Sessions can't clone code or push branches without GitHub access. The two ways to give it are authorizing the Claude GitHub App and running `/web-setup` in the terminal.

**Step 2: Check Auto-fix.** Auto-fix depends on the Claude GitHub App being installed on the repository. Installing the app on `web` also enables Auto-fix for pull requests in `web`. The same installation is needed on `api` and `billing`.

**Step 3: Check the project.** Project threads require the app on each repository they clone, whichever method a member used to connect. A developer who connected through `/web-setup` still can't have a thread clone `billing` unless the app is installed there.

**Step 4: Decide.** The team installs the Claude GitHub App on all three repositories, and members authorize it during web onboarding. This is the method best suited to browser onboarding and to teams that want Auto-fix.

**Result.** Members' sessions can reach any public repository plus `web`, `api`, and `billing`. If the team later creates a fourth private repository, sessions connected through the app can't reach it until the app is installed on it too.